`title`, `url`, `encrypted_content` and `page_age` are the fields that accompany `type` in a `web_search_result` entry. These entries sit inside the `web_search_tool_result` block of a Claude Messages API stream that uses web search. The first two describe the page found, `encrypted_content` is a string, and `page_age` was `null` in Anthropic's Claude Opus 5.6 example, shown here with its encrypted string shortened:

```json
{"type":"web_search_result","title":"Weather in New York City in May 2025 (New York) - detailed Weather Forecast for a month","url":"https://world-weather.info/forecast/usa/new_york/may-2025/","encrypted_content":"Ev0DCioIAxgCIiQ3NmU4ZmI4OC1k...","page_age":null}
```